Catching errors early is the reason Claude is told not to assemble a whole comps spreadsheet and present it only at the end. Four checkpoints with the user replace that approach: header layout before any data, input sources and periods before formulas, calculated margins before valuation, and reasonable-looking multiples before statistics. This staged confirmation is prescribed by comps-analysis, the comparable company analysis skill in Anthropic's GitHub repository anthropics/financial-services.